Rafael wants people to confirm before a long session changes to another model. In his web app built on the TypeScript Claude Agent SDK, no confirmation ever appears, and the change simply fails.

His `PreModelSwitch` hook returns `"ask"`. The hook's `permissionDecision` has three values: `"allow"` proceeds, `"deny"` cancels the switch, and `"ask"` asks the user to confirm. Only `/model` in an interactive session shows that prompt. Every other surface, `set_model` requests included, treats `"ask"` as a refusal.

For switches that arrive from his app, the hook therefore has to give a definite answer, with an optional `permissionDecisionReason`:

```typescript
return {
  hookSpecificOutput: {
    hookEventName: "PreModelSwitch",
    permissionDecision: "allow",
    permissionDecisionReason: "Switch confirmed in the app.",
  },
};
```

The `"defer"` value that `PreToolUse` hooks accept is absent from the `PreModelSwitch` type.